To send Claude a batch of corrections tied to exact lines of code in the Claude Desktop Code tab, collect them first and then press **Cmd+Enter** (macOS) or **Ctrl+Enter** (Windows), which submits them all together. Plain **Enter** adds a single comment after you type it. Each comment box opens from the **+** that shows up next to a line number when you hover over that line. Claude's resulting edits come back as a fresh diff. This feature is line commenting in the diff view.